`claude_code_approvals_org_settings_updated` is an activity type in the Claude Compliance API feed, returned by `GET /v1/compliance/activities`. It is recorded when Claude Approvals is set to on or off for a whole Claude organization. Its required boolean `enabled` carries the setting. With `true`, the organization allows Claude Approvals, and the feature can run in repositories that have a policy file, unless it has been turned off for that repository or for its GitHub organization. With `false`, Claude Approvals is blocked across the entire Claude organization, and merging a policy file afterward does not turn it on.